**The `skills-dir` allowlist entry**

`{ "source": "skills-dir" }` is an entry for Claude Code's managed allowlist `strictKnownMarketplaces` that matches no marketplace. Its job is to keep skills-directory plugins loading. Those are folders under `~/.claude/skills/` or a project's `.claude/skills/` that contain a `.claude-plugin/plugin.json`, and they stop loading once any allowlist is set without this entry. The entry does not help when `strictPluginOnlyCustomization` locks any customization type, because they then stop loading regardless. Plain skills, a `SKILL.md` with no such manifest, fall outside the allowlist.

```json
{
  "strictKnownMarketplaces": [
    { "source": "github", "repo": "your-org/approved-plugins" },
    { "source": "skills-dir" }
  ]
}
```